**I read that re-uploading the same files reruns skill registration. Did that on our pinned plugin and nothing changed. Why?**

That one-step fix works only for plugins that are not pinned. On a pinned plugin (one whose served version was chosen through `served_version_id`), an upload alone registers nothing with claude.ai. Setting `served_version_id` to the version that is already served registers nothing either.

The repair in the Plugins API has two steps: upload the files as a new version, then set `served_version_id` to that new version. You have done the first, so the second remains. Confirm as well that the version's content scan and the plugin's installation settings aren't the reason members can't use the skills.